Two administrators at sister companies each fixed a mistyped telemetry address for the Claude add-ins, and both want to know when data will start flowing. Marta's company is on Claude Enterprise. Olu's company runs a direct-provider deployment on Amazon Bedrock and hands out configuration from a bootstrap endpoint, a service that returns the add-in's settings as JSON.

For the custom OpenTelemetry collector of Claude for M365 (the Claude add-ins for Excel, PowerPoint, Word, and Outlook), the timing of a corrected `otlp_endpoint` depends on where it is set.

Marta changed it in the Claude admin console, so the correction applies the next time the add-in loads. Olu changed the bootstrap endpoint response, so his applies when the add-in next loads, or at its next scheduled call to the endpoint, before the response expires. Until then, an add-in holding a refused address sends no traces or logs.